`_include` and `_revinclude` are FHIR search modifiers that bring related resources into a search, in opposite directions. According to the pagination reference of the `fhir-developer` skill in Anthropic's Claude for Healthcare plugin, `_include` includes referenced resources, while `_revinclude` includes resources that reference the searched resource. Both examples in the reference use the same value, `Observation:patient`:

```
_include=Observation:patient
_revinclude=Observation:patient
```